`POST /v1/deployments/{id}/run` manually triggers a scheduled Claude Managed Agents deployment (beta). The manual run lets a developer test immediately instead of waiting for the first scheduled firing, and it doubles as the smoke test. To retrieve results, read the latest `deployment_runs` entry and take its `session_id`. That ID leads to the session's Console URL and to its artifacts, listed in Python form as:

```python
files.list(scope_id=session_id)
```